**An `overridden` warning in a session that keeps running under `refuse`**

A Code session over SSH in Claude Desktop can show the sandbox warning `overridden` and carry on, even though the organization set `sshHostSandboxUnavailable` to `refuse` to stop sessions on hosts without a working sandbox. One cause is that Claude Code on the host reported commands that are exempt from sandboxing. The sandbox doesn't apply to those commands, and Claude Desktop responds with a warning, not a refusal. The exempt commands are the ones listed in Claude Code's `sandbox.excludedCommands` setting.